A grocery distributor's ordering assistant uses a Claude Enterprise MCP tunnel with a server certificate that the company supplied. The switch to a new certificate authority (CA) is nearly done. One warehouse's install already has the new certificate, and the developer figures a quick try against it is enough to call the job finished.

The test belongs later, at the point when each install serves the new certificate. It consists of a tool call through the tunnel.

A passing result is the condition for the final step. The developer then asks an Owner to open the tunnel's page from **Organization settings > Tunnels** in claude.ai and, under **Certificates**, revoke the CA whose fingerprint matches the old one recorded at the start. Until the test passes the old CA stays, since an install still using it would fail requests immediately after revocation.